`/claude-api hillclimb` is a workflow for improving a Claude-powered app against a fixed eval by running the eval, reading the failures, changing the codebase and running again. It separates a runnable eval from a trustworthy one. Having a script that executes and prints a score does not clear you to start, because the harness (the code that runs and scores the cases) may be reporting something false. A set of must-pass harness checks therefore comes before round 1. The workflow rates a climb on a broken measurement as worse than no climb at all.